**Our Claude Tag bundle limits a Google Cloud service account key to the prefix `/bigquery/v2/projects/<project>/`. So sessions behind the self-hosted Agent Proxy can only touch data in that project, right?**

They can reach more than that. For BigQuery jobs and queries, the prefix checks just the project that appears in the URL. The tables and buckets that a job reads and writes are named in the request body, which path limits never inspect.

As a result, a session's job can read every table or bucket that the key's service account is able to read. It can also write to any dataset or bucket that gives the account write access, even one that belongs to a different organization. The self-hosted Agent Proxy is in public beta.